**Valid advisor values for a 5.2 executor**

The advisor tool (beta) involves two models: the executor, which runs the request, and its advisor, named in the advisor's own `model` setting. If the executor is Claude Fable 5.2 or Claude Mythos 5.2, that setting has exactly two acceptable values:

```text
claude-fable-5-2
claude-mythos-5-2
```

Claude Fable 5 and Claude Opus 5.5, both accepted as advisors by a Claude Fable 5 executor, produce a 400 error under a Claude Fable 5.2 executor. Update the advisor in the same edit that updates the executor.